Your Anthropic representative is the second stop, reached only after someone who can open the Security posture page confirms that the page was not turned off for the organization. The organization might have been deleted, or the endpoint, Security posture, or your access might have ended for it. This one-time escalation answers a specific pattern at the Compliance API's Security posture endpoint: an earlier 200, then a 404 on several runs in a row.